# Troubleshooting Messages and Approvals in Claude Duet

These entries apply to Claude Duet, the proactive agent in research preview that can get things done in the apps you connect.

**Claude Duet took an action without asking me.**
It is built to check with you before important actions, like sending an email or making a purchase, but it won't always ask first. One such case is when it runs a task that you scheduled. To set a limit, turn off a connector's tools in your connector settings.

**An approval request arrived while I was busy.**
When Claude Duet asks for approval, it shows what it is about to do and waits for you. If you can't approve right away, it finishes the rest of the task and brings the approval back to you later. Review the request before you confirm it.

**Messages don't appear on my phone.**
Claude Duet writes to you in your main thread, and you also see the message on your phone when notifications are on. Turn them on. The agent works on its own computer in the cloud, so it can keep working after you close the app.

**I received a message that I didn't ask for.**
That is expected. Claude Duet sends four kinds of messages:
- a morning brief that picks what most needs attention across email and calendar, and can start first steps such as drafting replies for review
- updates on your tasks, including follow-ups on threads that have gone quiet
- something it noticed while checking your connected apps, which it does every few hours between tasks
- a request for your approval

**Something urgent was flagged late.**
Because the checks run at set intervals, an urgent item can arrive between them.